The self-hosted Agent Proxy for Claude Code handles each request from a self-hosted Claude Code session in two steps. It first checks the request with Anthropic's servers, and then, for a request that is allowed, it adds the organization's credentials. Anthropic released this Linux program in beta on December 18, 2026.